A continuous improvement lead at a furniture factory is trying out Claude on equipment failures, and her director asks which number they should watch to judge the trial.

The `breakdown-diagnosis` skill of the Claude for Manufacturing plugin names one metric for itself: mean time to repair, abbreviated MTTR. The skill's reasoning is that the plant is not producing for every minute a machine stays down, and that the largest component of MTTR is usually working out what is wrong rather than the repair itself.

That diagnostic work is the gap the skill addresses. It reads evidence such as maintenance history, photos and the manufacturer's troubleshooting tree, then ranks likely causes for the technician. The improvement lead can tell her director that mean time to repair is the measure the skill sets for itself.